`client.messages().withRawResponse().create(params)` is the raw-response form of a message request in the Anthropic Java SDK. The inserted `withRawResponse()` changes the result from a `Message` to an `HttpResponseFor<Message>`, which gives access to the status code, the HTTP headers and the raw body of the Claude API response. The same prefix works before any HTTP method call in the SDK.

```java
MessageCreateParams params = MessageCreateParams.builder()
    .maxTokens(1024L)
    .addUserMessage("Hello, Claude")
    .model(Model.CLAUDE_OPUS_5_6)
    .build();

HttpResponseFor<Message> message = client.messages().withRawResponse().create(params);
```